An on-call engineer named Tomás often reads alerts on his phone while away from his desk. He would like to tap something in a message and arrive at the screen where he can begin a new session in the Claude app, without hunting through the app first.

The Claude mobile app supports this. On both iOS and Android, a link can open the app's new-session page.

This differs from a Claude Code deep link. A deep link is a `claude-cli://` URL whose handler Claude Code registers on macOS, Linux, and Windows, and it opens a new terminal window on the computer where it is clicked. For his phone, Tomás needs the Claude mobile app's link for starting a session. His team's `claude-cli://` links remain the right choice for opening Claude Code in a terminal on a laptop or desktop.